Priya runs IT for a freight company and has put a new Claude Code policy on one pilot laptop before sending it to two hundred more. The same morning, a developer on another team tells her that the existing rules seem to do nothing on his machine. Both questions have the same answer.

Claude Code's managed settings are the settings an organization deploys to its developers' machines. To check that they are in force, Priya runs two commands on the machine in question. The first is `/status`, typed inside the Claude Code CLI in a terminal, which shows the managed source Claude Code selected. The second is `claude doctor`, which lists what Claude Code dropped. One command tells her where the policy came from, and the other tells her which entries never made it in.